Each Monday morning, an office manager named Felipe posts the same request in Slack asking the assistant to gather open items from the channel and list them. The result is what he wants every time, and he has a phone reminder just to prompt himself to send the message.

Claude Tag, Claude working in a Slack workspace, offers routines for this. A routine has Claude run a task on its own schedule, and the time to set one up is once the task already works. Felipe's request qualifies: he has run it by hand and is satisfied with what comes back.

A colleague whose request still produces uneven results should keep refining it first, replying in the thread to steer Claude, and move it to a routine after it works.